A JavaScript execution tool is a clear example of a model-controlled tool, one of the primitives of an MCP (Model Context Protocol) server. Given the request "calculate the square root of 3 using JavaScript," Claude is the party that decides to call this tool and run the calculation. The user only states the task, while the choice to invoke the tool belongs to the model.